**Automatic compaction when Amazon Bedrock rejects a long prompt through the Claude apps gateway**

Claude Code compacts automatically when it sees `prompt is too long`. Amazon Bedrock words that rejection differently, as `Input is too long for requested model.` A Claude apps gateway at v2.1.233 or later rewrites Bedrock's message into a token on which Claude Code also compacts, so a developer whose request was routed to Bedrock gets the same behavior. The token is `capability_rejected: prompt_too_long`.